**Must I convert my Ruby class to JSON Schema before calling Claude?**

*I wrote an output class for structured outputs and assumed the next step was exporting it to a schema hash. I can't work out which method does that.*

No export step is needed. The Claude Ruby SDK takes the class directly: put the class constant under `format` inside `output_config` when you call `client.messages.create`. The class is a subclass of `Anthropic::BaseModel`.

```ruby
class Output < Anthropic::BaseModel
  required :city, String
  required :latitude, Float
end

message = client.messages.create(
  model: Anthropic::Model::CLAUDE_OPUS_5_6,
  max_tokens: 1024,
  messages: [{ role: "user", content: "name a port city and its latitude" }],
  output_config: { format: Output }
)
```

The value of `format` is `Output`, the class itself. This request goes to Claude Opus 5.6, one of the models that support structured outputs, and the parsed result is available afterward in `message.parsed_output`.